**Worked example: a blocked connection to the Claude API**

Priya is a developer whose script sends requests to the Claude API. Each run ends with an API connection error.

She begins by checking whether something is blocking the connection to the Claude API endpoint, the address that her requests go to. Two kinds of block are worth checking: firewall rules, which decide what traffic is allowed through, and network restrictions. In her case, she finds a firewall rule that stops the connection.

Finding the rule does not fix anything yet. Her next step is to configure the firewall to allow the connection to the Claude API endpoint. Had the block come from a network restriction, she would have changed the network settings in the same way, so that they permit the connection. With the change made, she runs the script again.

Suppose the error remains and Priya wants help from Anthropic's Support team. She has her Claude Console account open, so she clicks her initials in the lower left corner and then clicks "Get help."

Her colleague Tom, who hits the same error while reading the Claude Help Center, takes the other route. He clicks the message icon in the bottom right of the Help Center, which also puts him in contact with the Support team.